While drawing an architecture diagram for a language-tutoring iPad app, a developer puts an Apple server between the app and Claude. His reasoning is that the calls pass through Apple's Foundation Models framework, so Apple probably relays them.

That box should come off the diagram. The app uses Claude for Foundation Models, the beta Swift package that exposes Claude as a server-side model in that framework on the OS 27 betas, and its requests travel straight from the app to the Claude API. Apple has no place in the request path, and it sees neither the prompts the app sends nor the responses Claude returns. The framework supplies the programming interface, `LanguageModelSession`, while the default destination for traffic is `https://api.anthropic.com`.